**How to keep a model out of Cowork on an Enterprise plan**

Cowork is the agentic-work tab in the Claude Desktop app. Although Claude Code runs its sessions, Cowork by design gets no server-managed settings from the claude.ai admin console. Whether claude.ai applies the `availableModels` allowlist from those settings to Cowork is a matter of plan. Team plans have a non-empty list applied. On Enterprise plans, claude.ai stopped applying it on November 30, 2026, both to Cowork sessions and to conversations in the new unified Claude experience. An Enterprise admin therefore uses a different control.

1. **Open the Models page.** Go to **Organization settings > Models** at claude.ai/admin-settings/models.
2. **Confirm that the model has a switch.** Haiku models have none, and neither does a model that isn't generally available.
3. **Consider who else uses the model.** The page cannot turn a model off for a single product, so there is no way to disable it there for Cowork alone.
4. **Disable the model.** Doing so sets an organization model restriction, which keeps the model out of Cowork and unified conversations.
5. **Check the Auto option.** You may see a setting for **Auto**. With it turned on, members who get Auto can continue to use the disabled models that it covers in Chat and Cowork.
6. **Leave `availableModels` in place.** Claude Code outside Cowork continues to follow the list, so a setting like the one below still limits the CLI and IDE, for example.

```json
{
  "availableModels": ["sonnet", "haiku"]
}
```